Five kinds of access can be handed to a workload that trades its identity provider's JWT for a Claude API token through Workload Identity Federation. General non-administrative use of a workspace is `workspace:developer`. Inference alone is `workspace:inference`. Managing MCP tunnels is `workspace:manage_tunnels`. Administering the organization through the Admin API is `org:admin`, and reading a flagged message through the Safety Cases API is `flagged_messages:read`. The chosen value goes in the federation rule's `oauth_scope`.